`top_k` alone decides how many tools come back from the embedding-based search in the Claude Cookbook recipe "Tool search with embeddings" (Python, November 24, 2025). No minimum similarity score is applied, so low-scoring tools can fill the list. The call `handle_tool_search("stock market data", top_k=3)` showed this with its third result.

```
1. get_stock_price (similarity: 0.524)
2. get_market_news (similarity: 0.469)
3. calculate_compound_interest (similarity: 0.244)
```